Preserved thinking determines which thinking blocks from earlier turns a supported Claude model can use when they are sent back. Its status is stable on all seven platforms that list it: the Claude API, Amazon Bedrock, Amazon Bedrock (bedrock-runtime), Claude Platform on AWS, Claude Models on Google Cloud (Anthropic managed), Claude Models on Google Cloud (Google managed) and Microsoft Foundry.